Henrik leads legal operations, and his team has just reworked how it ranks AI projects. He asks where the tool keeps what it learned about the team, and whether old answers are locked in.

The ai-governance-legal plugin from Anthropic's claude-for-legal repository keeps its material in one directory:

```
~/.claude/plugins/config/claude-for-legal/ai-governance-legal/
```

There it maintains a practice profile (governance tiers, red lines and policy commitments), a use-case registry, impact assessments and vendor AI reviews. During setup it learns the user's practice, risk calibration and house conventions, and it writes them into a plain-text file that the plugin reads every time.

Nothing Henrik answered is fixed. The orientation given by the cold-start-interview skill, the plugin's setup interview, says: "Everything you answer can be changed later."